Amazon Bedrock identifies Claude Opus 4.7 with two prefixed model IDs, one for each of its platform listings. On Amazon Bedrock the ID is `anthropic.claude-opus-4-7`. On Amazon Bedrock (bedrock-runtime) the ID gains a further `global.` prefix and reads `global.anthropic.claude-opus-4-7`. Both differ from the unprefixed `claude-opus-4-7` used on the Claude API.

```
Amazon Bedrock:                    anthropic.claude-opus-4-7
Amazon Bedrock (bedrock-runtime):  global.anthropic.claude-opus-4-7
```